# Where Claude Platform changes are published, and what changed for Console admins in January 2027

Anthropic keeps separate change logs for its products. The Claude Platform release notes cover the Claude API, the client SDKs and the Claude Console, with the newest entries at the top. Claude Apps have their own release notes in the Claude Help Center. Claude Code updates are recorded in CHANGELOG.md in the `anthropics/claude-code` repository on GitHub. A developer who maintains an API integration therefore watches the platform notes, while someone tracking Claude Code reads the changelog in that repository.

The entry for January 7, 2027 matters to anyone who automates a Claude Console organization. From that date, an API key cannot by default carry out sensitive actions in the organization, and inviting a member is one example of such an action. The credential to use for this work is an access token.

Many organizations already had scripts that did these things with API keys. So that those scripts would keep running, Anthropic switched on a setting that permits API keys to perform sensitive actions, and it did this for most organizations whose keys had recently performed them. An admin should look at the setting, because it also gives API keys the ability to manage admins.

The Admin API changed on the same day: in most Claude Console organizations it can now manage admins. A request to remove an admin or change an admin's role used to fail, and it can now go through. Any script that syncs members from another system should be checked for what it sends about admins.